**The `<Version>` element of a Claude for M365 manifest**

`<Version>` is the manifest element that holds the version number of a Claude for M365 add-in manifest (for Claude for Excel, PowerPoint, Word, or Outlook). Raise it before you redeploy a changed manifest from the Microsoft 365 admin center, for example from `1.0.0.1` to `1.0.0.2`. Microsoft requires a higher version number for every manifest change. If the number stays the same, Office can keep using the old manifest.